**Flourish MCP Server: how many tools, and what are they called?**

Nine. The Flourish Financial listing in the Claude marketplace shows these tools for the Flourish MCP Server, which connects financial advisors to Flourish client data from Claude:

```
flourish_get_me
flourish_get_pending_invitations
flourish_get_rates
flourish_get_user
flourish_invite_user
flourish_list_users
flourish_search_users_by_email
flourish_search_users_by_id
flourish_search_users_by_name
```

Every name begins with the prefix `flourish_`. Four of the names continue with `get`, three with `search`, one with `invite` and one with `list`.